Up to 10 user profile IDs can narrow a list of Anthropic workspaces to those with one of the profiles attached. In the Anthropic Terraform provider this is done with `user_profile_ids` on the `anthropic_workspaces` data source. It shipped on 2026-12-15 in release 0.2.0, alongside two other additions: automatic approvals of spend-limit increases began to be reported, and Amazon Bedrock gained caller types for IAM users and root users.